**Q: What gets cleaned before the tests are re-run during verification?**

The code-modernization plugin's `modernize-verify` command for Claude Code tells Claude to delete each module's build output and runner caches first: `target/`, `build/`, `bin/`, `obj/`, `__pycache__/`, `.pytest_cache/` and `.jqwik-database`. The stack's own clean command can be used instead when it works offline. Claude then runs the full test suite. For Maven it also passes this flag:

```
-Dmaven.test.failure.ignore=true
```

For a same-stack uplift, a move to a newer version of the same technology, the cleaning applies to the units the baseline covers, and the suite is run with the command recorded in `BASELINE.md`.